**I figured monitoring Claude and evaluating it meant two separate trace destinations. Is that so?**

Not necessarily, since several partner platforms for Claude's OpenTelemetry traces cover both jobs. Arize AI is a unified observability and evaluation platform for AI. Langfuse is an open-source platform for agent observability and evaluation. Splunk is meant for observing, evaluating and securing agents.

To build evals from real conversations, check the content mode, the setting that decides whether spans (the steps of a trace) include prompts and responses. Metadata only is the default and leaves them out, while Full content includes them. The receiving platform stores that content under its own access and retention settings, so confirm those meet your organization's requirements before switching it on.